`elm.relay.anthropic.com` and `maple.relay.anthropic.com` are the two hostnames that the tunnel client (`tunnel-client`) of a Claude Enterprise MCP tunnel connects to. A firewall can list them exactly, or it can allow `*.relay.anthropic.com` in their place. With the wildcard, a hostname added later requires no firewall change. Anthropic gives notice before it adds a hostname, which is the signal to update an exact list.